Nadia builds standard Linux developer images for her company and wants memory limits to behave identically next quarter. She has set `CLAUDE_CODE_TOOL_MEMORY_LIMIT`, which caps Bash, PowerShell, and Monitor tool commands on Linux and WSL, and assumed that settled everything.

One piece is still open. Claude Code can count other processes, such as local MCP servers or language servers, against the same cap. While `CLAUDE_CODE_TOOL_MEMORY_CGROUP_EXCLUDE` is unset, the set of those other capped kinds comes from configuration Anthropic delivers from the server, and it can change over time. To fix the set in place, Nadia should give the variable a value, which requires Claude Code v2.1.246 or later:

```bash
export CLAUDE_CODE_TOOL_MEMORY_CGROUP_EXCLUDE=all-new
```

That value caps only Bash, PowerShell, and Monitor commands. A comma-separated list of exempt kinds, or `none`, also pins the set.